`budget_tokens` values over 32,000 come with a delivery recommendation: send those requests through batch processing. The field sets the thinking budget for extended thinking, the deprecated Claude Messages API mode supported on earlier models such as Claude Opus 4.5. Requests with budgets that large are long ones and risk timeouts, which batch processing avoids. Claude 4.7 and later models reject `budget_tokens` at any size.